**Scenario: a morning with connected tools in Claude**

Dev, a product manager, has linked several work tools to Claude through connectors, which let Claude reach outside applications from inside a conversation. He wanted both Jira and Confluence, and he found them under one entry. Anthropic's directory lists connectors rather than individual apps, and the Atlassian connector covers both. He also connected Slack, Gmail and HubSpot.

Claude takes connected tools into account when responding, so Dev writes ordinary requests:

- For Jira: "Summarize the status of our product launch project"
- For Slack: "What did the team decide about the timeline in yesterday's discussion?"
- For Confluence: "Search our documentation for our brand voice guidelines"
- For HubSpot: "What's the status of the Acme Corp opportunity?"

Those four requests involve searching, retrieving and summarizing. His next one asks for a change: "Create a new task for reviewing the Q4 budget proposal." Claude can create content, update records and execute tasks in connected applications, but only where the connector allows the action and Dev has granted the permission.

Later he wants a message that he believes went only to the CEO. The Gmail connection cannot supply it. Through a connector, Claude can access only the data that the connecting user can access, so Dev's work email gives Claude his own inbox and not the CEO's. A request such as "Find the email thread where we discussed the vendor contract" fits that limit, because the thread is in his own mail.